An exchange that combines thinking and tool use on the Claude API proceeds in three stages. In turn 1, the request holds the tools configuration and a user message, and Claude returns thinking, a text response and a tool use request. In turn 2, the client resends every block from turn 1 and adds the `tool_result`, which holds the tool's output. In turn 3, the earlier inputs and the previous turn's output are carried forward, and the client adds the next `user` turn.